Marisol works in customer support and uploaded a skill that drafts replies in her team's house style. She can't use it. In her company's Claude Enterprise organization it is marked **Not reviewed**, and a banner says the scan didn't complete. She wonders whether she has to rewrite something.

This message comes from skill and plugin security scanning, the Enterprise feature that checks added skills and plugins for signs of misuse. An incomplete scan is a separate result from a failed one, although the skill is unusable in both cases. If the banner has a **Retry** button, Marisol selects it and Claude scans the skill again. The same applies to a plugin whose scan didn't complete. Her skill becomes usable once a scan passes or ends in a warning.